**Q: I tend to `git add` without looking closely. Am I right that reports from the Claude Security plugin for Claude Code won't get committed by accident?**

A: You are. The `CLAUDE-SECURITY-<timestamp>/` report directory carries its own `.gitignore`, so a stray `git add` never sweeps a report or a suggested patch into a commit. The report stays searchable where it sits. The run's working files are also removed once the report is written, which leaves the directory holding only what you read. If you do want a report in history, delete that one `.gitignore` and commit the report like any other file.